A researcher has a backlog of old interview audio files to turn into text, and also wants text from next week's live calls as people speak.

The partner-built Zoom plugin for Claude (anthropics/knowledge-work-plugins) treats these as different jobs in the use-case index of its `zoom-general` skill. For the backlog, "Scribe Transcription Pipeline" uses AI Services Scribe for on-demand file transcription and batch archive processing. For live calls, there are three entries. "Real-Time Media Streams" consumes live media and transcript streams via RTMS. "Transcription Bot (Linux)" runs Linux meeting bots for live transcription workloads. "Meeting Bots" is the broader guide to bots that join meetings, capture them, and do real-time analysis.

The files are `use-cases/scribe-transcription-pipeline.md`, `use-cases/real-time-media-streams.md`, `use-cases/transcription-bot-linux.md`, and `use-cases/meeting-bots.md`.